Kenji manages an apartment building and already has two things he made with Claude: a maintenance request tracker and a slide deck for the owners' meeting, made in Claude Slides. He'd like both on his desktop as standalone programs and can't find where to begin.

For an existing Claude artifact, the route to a desktop app is the "Install as app" beta feature. Kenji first updates Claude for Mac or Windows. He then opens the artifact, in this case the tracker, and chooses "Install as app" from the Share menu.

The deck is a different matter. Some artifacts can't be installed, including Claude Docs, Slides, and Sheets, so his presentation can't become an app this way. Anthropic names those three as included among the exceptions, and it suggests trying the feature with an artifact used every day, which describes the tracker well.